"It follows the Methodology section and precedes Financial Analysis, forming part of a comprehensive report that covers ten research domains across the organization." A line like this tells a search system where a chunk sits, what its neighbors are and what the whole report is about. Similar snippets can flag cross-references, such as an incident ID that also turns up elsewhere in the report. Descriptions of structure and relationships like these are the context Claude is prompted for in contextual retrieval, taught in the Claude Academy course "Claude with Amazon Bedrock".